**The Facilitator role and MCP maintainership**

Facilitator is an informal role in a Model Context Protocol (MCP) Working Group or Interest Group, responsible for helping shepherd discussions and collaboration within the group. Anyone can self-nominate for it. Holding the role does not result in a maintainership role across the MCP organization. These terms are set out in SEP-1302, which was created on 2025-08-05, has reached Final status, and is preserved as a historical record of the accepted design.